**Q: If someone at Anthropic reviews my Claude Max chats for training, is my email address attached to them?**

No. When a Claude Free, Pro or Max user allows chats or coding sessions to help improve Claude, Anthropic automatically de-links that data from the user ID, such as the email address, before any review takes place. You don't have to request it. The same applies to Claude Code sessions run with one of those consumer accounts. De-linking concerns the account identifier, and what you type into a conversation is a separate matter. Anthropic uses tools to filter or obfuscate sensitive data, and it also recommends being thoughtful before sharing things like bank account details, medical information or login credentials.